# Design note: why Claude Enterprise connector rollouts usually start read-only

**Context.** A connector gives Claude access to another application at one of two levels. Read access lets Claude see the system: fetch a document, search a tracker, read a dashboard. Write access lets Claude change it: file a ticket, edit a page, create an entry. Read is the lower-risk level.

**Default design.** Most organizations deploying Claude Enterprise grant connectors read-only, limited to the groups whose work lives in the connected system. The exception is a group whose workflow clearly needs Claude writing into that system and whose risk owner, the person accountable for data risk, is comfortable with that.

**Rationale.** Starting read-only still gives members something to use on the first day, because fetch and search are valuable by themselves. It also sets aside the harder question of what Claude is allowed to alter. The organization gets time to see how members really use the reach before it answers that question.

**Expected evolution.** Write access commonly comes later. Two things precede it: a workflow demonstrates the need, and the risk owner signs off.

**Reversibility.** The default locks nothing in. All three controls can be changed afterward in organization settings:

- which connectors the organization has added
- which groups each connector is scoped to
- whether access is read-only or read-write, where the connector offers that choice

The two directions differ in cost, however. Moving a group from read-only to read-write takes nothing from its members, whereas taking write access away or removing a connector breaks workflows that depend on it. A group that begins read-only and is widened later avoids that breakage.